**How do I get one tool call, never zero and never two?**

My pipeline on the Claude API expects a single `tool_use` block from each response. Disabling parallel calls under `auto` still lets plain-text replies through.

**Answer:** Change the type. When the `tool_choice` type is `any` or `tool`, setting `disable_parallel_tool_use` to `true` makes Claude call exactly one tool. With `any`, the object looks like this:

```json
{"type": "any", "disable_parallel_tool_use": true}
```

Under `auto`, the same flag only means at most one call, which explains the text replies you saw. Check your model first: the `any` and `tool` types need forced tool use, and models without it return a 400 error. Claude Opus 5 is one model that supports it.